In a debate-practice app on Claude Fable 5.2, Claude argues against the student and later switches to judging the round under new instructions. The developer branches the conversation, sets the judge's prompt, and gets a 400.

The app uses the SDK helper for message threads, a beta Messages API feature that briefly stores conversations on the server. Branching was done with the helper's `fork`, and a fork keeps the conversation's `thinking` and `redacted_thinking` blocks. On Claude Fable 5.2, a changed `system` or `tools` makes those blocks invalid, so the fork's create request can fail.

The route that works goes through `params`:

1. Take the existing helper's `params`.
2. Remove every `thinking` and `redacted_thinking` block from `messages`.
3. Set the judge's `system` prompt and create a new thread from the result.

Claude Fable 5.2 then judges the round without its earlier reasoning.